Choosing where to save a downloaded Claude Managed Agents session file in Python comes down to two IDs. The session ID names a per-session folder under `session_files`, and the file ID names the file inside it. The value to leave out of the path is the entry's `filename` attribute, because it is untrusted. Here `f` is an entry from `client.beta.files.list` for the session.

```python
import os

out_dir = os.path.join("session_files", session.id)
out_path = os.path.join(out_dir, f.id)  # built from f.id, never f.filename
```